**Q: `SKIP` on both `path` lines. Does that mean the Claude Enterprise MCP tunnel client never tested my forward proxy?**

`SKIP` is the normal prefix for `path` lines in the output of the tunnel client's `doctor` command. The connection gets tested by the `auth` check, so the `path` lines are skipped. What matters on a `path` line is whether it names your forward proxy.

For each of the two `relay.anthropic.com` hostnames, confirm two things:

- A `path` line names the forward proxy.
- An `auth` line starts with `OK`.

One good hostname isn't enough, because the check passes only when both meet both conditions. If either falls short, stop there, fix the cause, and run `doctor` again.